# Troubleshooting: my Claude Academy completion badge is missing

**Symptom:** You believe you finished a course on Claude Academy (academy.claude.com), but no completion badge, the credential for a completed course, appears on the Your learning page.

**Cause 1: a quiz hasn't been passed.** Finishing lessons doesn't earn the badge. You need a pass on each lesson quiz and on the final assessment, where the course has one. Look at the course page for an outstanding quiz. The badge is issued as soon as you pass the last one.

**Cause 2: the quiz you need is closed.** Academy sets no cap on retakes, and normally you can try again right away. The exception is the daily limit on completion badges. If you have reached it, the quiz reopens at midnight US Pacific time.

**Cause 3: Academy couldn't fill in your name.** Badges are normally issued automatically under your Claude account name when you pass the final required quiz. When that name can't be pre-filled, the badge may be absent from Your learning. Open the course, claim the badge and type your name. Your quiz passes are stored, so you have lost nothing.

**Not a cause: the feedback form.** Some learners close the tab on the end-of-course feedback form without submitting it and assume the badge is gone. The form has no link to the badge. Issuance happens at the moment the final required quiz is passed, which comes before any feedback step.